**Q: My rule flags an upload whenever the Purview result has `type` equal to `found`, but it fires on files with no label at all. What did I get wrong?**

The rule tests too little. In the Get chat messages response of Anthropic's Compliance API, each uploaded file has `purview_sensitivity_labels`, the Microsoft Purview sensitivity labels it had at upload. Type `found` alone does not mean that the file had a label, because `found` with an empty `labels` list is the one result that means it had none. Test the entries of `labels` as well. In Python, for one entry `file` of a message's `files`:

```python
result = file.get("purview_sensitivity_labels")
labeled = bool(result and result["type"] == "found" and result["labels"])
```

A false result here does not always mean unlabeled. Treat null, and any `type` that you do not recognize, as an answer that is not known. The values come from unsigned text in the file, so they are an alert signal and not proof.